**Two techniques for consistent Claude behavior: chaining prompts and holding a character**

Applications built on the Claude API can lose consistency in different ways, and two prompting techniques address two of them.

The first concerns complex tasks. Prompt chaining means breaking a complex task into smaller, consistent subtasks and giving each subtask a prompt of its own. A workflow that reads a support ticket, classifies it and drafts a reply becomes three prompts, one for each step. Because each prompt covers a single subtask, chaining reduces inconsistency errors across scaled workflows, where the same job runs many times.

The second concerns role-based applications, in which Claude speaks as a named assistant or persona. A consistent character in such an application requires deliberate prompting, and that prompting has two parts.

Part one is setting the role. The system prompt defines Claude's role and personality, and that definition is a strong foundation for consistent responses. The description should be detailed. It should cover the character's personality, its background and any specific traits or quirks, because such information helps the model emulate the character's traits and generalize them.

Part two is preparing Claude for possible scenarios. The developer lists common situations in the prompt and writes the expected response for each. This "trains" Claude, through the prompt text itself, to handle diverse situations without breaking character.

The techniques answer different questions. Chaining decides how much work one prompt carries, while role prompting decides who Claude is as it does that work.